`AnthropicBedrock()` and `AsyncAnthropicBedrock()`, the Bedrock clients of the `anthropic` Python SDK, require an AWS region in version 1.x. With no region configured, they raise `ValueError` at construction. The 0.x releases handled this case differently: they issued a warning and fell back to `us-east-1`. Passing `aws_region=` is one way to meet the requirement.

```python
import anthropic

client = anthropic.AnthropicBedrock(aws_region="us-west-2")  # example region
```